"The check found nothing, so can I tell the team it's safe?" A privacy counsel named Wen asks this after vetting a community skill with the Legal Builder Hub plugin from Anthropic's `claude-for-legal` repository.

A clean result does not support that statement. Both the hub's installer and its `skills-qa` skill scan community skills for prompt-injection patterns. They look for:

- override or authority claims
- out-of-scope reads and writes
- external URLs
- hidden unicode
- shell execution
- credential asks

These are AI-heuristic scans, and the plugin labels them explicitly as such. The README warns that "a clean scan is not a security audit, it is a prompt to read the text yourself." Wen's next step is to read the skill's raw `SKILL.md`, which the installer displays in full, and form her own view.